A cell biologist reads a colleague's design report and asks what the designs were actually tested against. On a living cell, she points out, a surface protein may carry sugars, sits near a membrane and has close relatives.

The report came from the PD-L1 sample of the binder-gauntlet skill in anthropics/life-sciences. There the design construct, meaning the piece of protein every candidate is refolded against, is the bare IgV domain of human PD-L1: residues 18–132 of UniProt Q9NZQ7, 115 residues, written to `target/construct.fasta`. The sample README spells out what is missing: "no glycans, no membrane, no PD-L2 to be selective against". PD-L2 is the closest paralogue of PD-L1 and is available only as an optional counter-target control. Membrane-proximal and glycan-shielded faces are outside what the sample covers, so the report says nothing about them.